**Briefing: HCLTech joins the Claude Partner Network**

*What happened.* Anthropic announced on October 21, 2026 that it was partnering with HCLTech. With the partnership, HCLTech became a Global Premier Partner in the Claude Partner Network.

*What the tier means.* Global Premier Partner is the highest tier in the Claude Partner Network, and it requires 1,000 certified practitioners.

*Who the partner is.* Anthropic's announcement described HCLTech as a global technology company with more than 230,000 people in 60 countries.

*Where Claude was going.* As of the announcement, HCLTech was bringing Claude into its business in three places:

1. A dedicated Anthropic Business Unit and Center of Excellence, through which HCLTech would build agentic solutions on Claude for its clients.
2. HCLSoftware products, where Claude would be embedded.
3. AI Force, the platform that HCLTech uses to run IT services for clients, which would receive both Claude and Claude Code.

*A shared design condition.* HCLTech was designing each of the three with guardrails and human review, according to the announcement.

*How to read the timing.* The partner status was stated as taking effect with the announcement. Building the agentic solutions, embedding Claude in HCLSoftware products and integrating it into AI Force were stated as things that HCLTech would do.